**Cheaper judge, more caching, fewer cases**

A cheaper judge, more aggressive caching and trimming are the three levers for lowering the cost of a full eval run on a Claude-powered app. The first switches the judge, the model that grades outputs, to a less expensive model. The second caches more aggressively. The third cuts the input set down to the discriminating cases, those whose pilot results carry the most signal. Offer them when the cost estimate is not acceptable.